**Q: According to Anthropic, what do the people who get real results from AI at work do differently?**

They embed AI into how work actually gets done, according to Anthropic's Claude Cowork deployment guide, "Deploying Claude across your organization." The guide gives three illustrations: AI that reads the same spreadsheets the analysts read, drafts against the same templates the legal team uses, and updates the same CRM (customer relationship management system) the sales reps use. The AI then hands back "finished work rather than suggestions." The guide sets this against the chatbot habit it says most of an organization still has, where a person asks a question, gets an answer and then does the work personally.